A researcher stopped a long literature-review conversation with her agent on Friday and wants to continue it on Monday. Her workaround so far has been to paste a summary of the earlier exchange into a new prompt.

Her agent is built on the Claude Agent SDK for Python and already mirrors transcripts to Redis through `RedisSessionStore`, the reference `SessionStore` adapter that she copied into her project (example code, not maintained for production). She can resume from Redis by passing both the store and the earlier session's ID in `resume`:

```python
import redis.asyncio as redis
from claude_agent_sdk import ClaudeAgentOptions, query

from redis_session_store import RedisSessionStore

store = RedisSessionStore(
    client=redis.Redis(host="localhost", port=6379, decode_responses=True),
    prefix="transcripts",
)

async for message in query(
    prompt="Continue where we left off",
    options=ClaudeAgentOptions(
        session_store=store,
        resume="previous-session-id",
    ),
):
    ...
```

She replaces `"previous-session-id"` with Friday's session ID. The client needs `decode_responses=True`.